**Profile: Sahil Lavingia's view of AI and creative work**

Sahil Lavingia, founder and CEO of the creator e-commerce platform Gumroad, did not start out enthusiastic about AI. In Anthropic's customer case study on Gumroad, which adopted Claude 3.5 Sonnet for coding, he recalls worrying about what AI might do to creative industries. His explanation for the turnaround was: "Seeing how Claude enhances productivity without replacing human creativity changed my perspective." He added that he came to see AI as a powerful tool for creators and for his team.

His forecast for creative professions rests on the idea of promotion. "I don't think artists, writers, and engineers will be 'unemployed' by AI," he said. "Instead, they'll be promoted to directors, editors, and product managers." This is a prediction on his part.

A member of his staff used the same word to describe something that had already happened. Vatsal Kaushik of Gumroad's customer support team said Claude had "effectively promoted" the company's customer supporters. Months earlier, he said, they had mostly answered creators' questions after creators reached out. With Claude they resolved queries faster and improved the platform by "shipping features and squashing bugs."

Lavingia also named the areas Gumroad was exploring at the time. Two were aimed at creators' products: better product descriptions and new product ideas. The other three were legal document generation, natural language account management, and automated content moderation. He described all five as explorations.